**Q: When does the federal Office for Human Research Protections need to hear about an unanticipated problem?**

The NIH/FDA protocol template in Anthropic's clinical-trial-protocol skill ties this duty to the institution's assurance. For research covered by an assurance approved for federal wide use by the Office for Human Research Protections (OHRP), the template says that Department of Health and Human Services (DHHS) regulations at 45 CFR 46.103(a) require institutions to promptly report any unanticipated problems to OHRP. The obligation falls on the institution. The template presents it in Section 8.4.2 as an addition to the written procedures for reporting to the IRB, institutional officials and any supporting department or agency head.